# How to Delete an RBAC Group With curl (Claude API, Beta)

These steps remove one RBAC Group with the Claude API's Delete RBAC Group endpoint, a beta endpoint for Claude Enterprise organizations only. A group that an identity provider provisioned (source type `"scim"`) cannot be deleted this way while a directory is connected, so rule that case out first.

**Step 1: Set two shell variables.** Put the ID of the group in `RBAC_GROUP_ID`. It fills the endpoint's single path parameter, the string `rbac_group_id`. Put your key in `ANTHROPIC_API_KEY`.

**Step 2: Send the request.**

```bash
curl https://api.anthropic.com/v1/organizations/rbac_groups/$RBAC_GROUP_ID \
    -X DELETE \
    -H 'anthropic-version: 2026-10-21' \
    -H "Authorization: Bearer $ANTHROPIC_API_KEY"
```

The `-X DELETE` flag sets the HTTP method. The key travels in the `Authorization` header as a Bearer token. The `anthropic-version` header takes a string and is optional for this endpoint; here it carries `2026-10-21`.

**Step 3: Read the reply.** HTTP status 200 signals success, and the body has this form:

```json
{
  "id": "rbac_group_012rppKaSVsmTo6NqRDXQXNF",
  "rbac_group_id": "rbac_group_012rppKaSVsmTo6NqRDXQXNF",
  "type": "rbac_group_deleted"
}
```

The `type` value `rbac_group_deleted` marks the object as the result of a deletion. In this sample body the group's ID shows up twice, once under `id` and once under `rbac_group_id`.